A recipe-planning app has sent every meal suggestion through Claude Opus 4.7 since launch. The developer notices that the model now carries a "legacy" label and wonders whether the app is about to break.

Nothing forces an immediate change. Claude Opus 4.7 has the status "Active (legacy)", which means it is an older model that is still available, so the app can keep calling `claude-opus-4-7`. Anthropic does recommend considering a move to Claude Opus 5.6, which is the current Opus model. A migration guide for Claude Opus 5.6 describes what changes when moving from Claude Opus 4.7, and it is the place to start when the developer schedules that work.